Verifying coverage in an investigation calls for a record of everything reviewed, and not only of the items that stood out. Anthropic's Employment Counsel plugin (employment-legal, in the GitHub repository anthropics/claude-for-legal) keeps such a record when data is added to an open investigation: batches of documents are run against the documented pull criteria, significant items are surfaced, and all reviewed material is logged. The skill responsible is `investigation-add`.